**Briefing: what a reviewer does in a diff review playground**

A diff review playground, built from the diff review template of the playground skill in anthropics/claude-plugins-official, presents a git diff with syntax highlighting. The reviewer comments by clicking lines, and the comments feed into a generated prompt for code review feedback.

**Controls.** The template defines four. Line commenting works by clicking any diff line, which opens a textarea beneath it. A comment indicator, shown as a badge, marks the lines that have feedback. Save and Cancel buttons inside the comment box persist or discard the comment. A copy button in the prompt panel sends all comments to the clipboard.

**Saving.** The template's `saveComment(lineId)` function trims the textarea's value before deciding what to do with it:

```javascript
if (comment) {
  comments[lineId] = comment;
} else {
  delete comments[lineId];
}

renderDiff(); // Re-render to show comment indicator
updatePromptOutput();
```

Non-empty text goes into the `comments` object, while saving an empty box deletes that line's entry. Either way, the diff is re-rendered and the prompt is refreshed.

**The prompt.** With no comments, `updatePromptOutput()` displays "Click on any line to add a comment...". Otherwise the text opens with "Code Review Comments:" and appends one block for each commented line, giving the location, the trimmed code and the comment:

```javascript
output += `📍 ${file}:${lineNum}\n`;
output += `   Code: ${content.trim()}\n`;
output += `   Comment: ${comments[lineId]}\n\n`;
```